A tester must try the same Zoom demo on his laptop, on a server with no display and over a remote login. The demo is videosdk-linux-qt-quickstart, the Qt template for the Zoom Video SDK on Linux.

The Zoom plugin's video-sdk/linux skill lists four packages to install and has `Qt6_DIR` exported before CMake runs:

```bash
sudo apt install -y qt6-base-dev qt6-tools-dev libasound2-dev cmake

cd videosdk-linux-qt-quickstart/src
mkdir build && cd build
export Qt6_DIR=/usr/lib/x86_64-linux-gnu/cmake/Qt6
cmake .. && make -j$(nproc)
```

On a desktop, `./run_qt_demo.sh` needs nothing more. Other environments need a setting: `offscreen` for headless servers, `wayland` for Wayland, or X11 forwarding through `ssh -X` with `DISPLAY` set.

```bash
QT_QPA_PLATFORM=offscreen ./run_qt_demo.sh

QT_QPA_PLATFORM=wayland ./run_qt_demo.sh

ssh -X user@host
export DISPLAY=:10.0
./run_qt_demo.sh
```